**Why the Claude apps gateway must be told its own origin**

Clients can spoof `X-Forwarded-*` headers, so the Claude apps gateway doesn't use them to work out its own origin. It still needs that external `https://` origin to construct discovery metadata and the `redirect_uri` for the identity provider, and to enable telemetry. A gateway bound to a non-loopback `host`, including the default `0.0.0.0`, fails to boot when the origin is missing. The field in `gateway.yaml` that supplies it is `listen.public_url`.

```yaml
listen:
  host: 0.0.0.0
  public_url: https://claude-gateway.example.com
```